**Q: When Anthropic works with an expert partner like Diode Computers to improve Claude, the partner gets a private model and everyone else sees no change, right?**

That isn't how Anthropic describes it. In its December 12, 2025 article on working with Diode Computers, Anthropic says that when it uncovers gaps in Claude's capabilities on domain-specific tasks requiring deep subject matter expertise, it can partner with experts in the field to teach Claude to improve on those tasks. The resulting knowledge is encoded in the Claude models that are released publicly. According to Anthropic, all users of Claude models therefore benefit, whether they work in Claude Code, in claude.ai, or in their own Claude-powered systems and applications.